Claude Cowork uses the most precise tool first when it is assigned a task. First come connectors, such as Gmail, Google Drive, Microsoft 365, or Slack. If no connector exists for the needed tool, Claude may use a browser: the one built into the Claude Desktop app, or the user's own Chrome through Claude in Chrome if that is the preferred browser. Last is screen interaction through computer use, where Claude clicks, types, and navigates desktop apps. Computer use is in beta for Pro, Max, and Ultra plans in Claude Desktop on macOS and Windows.